Samir's monthly mail merge sends each employee a note about their Claude spend, and it crashes on rows with no address or with the name "Deleted User". His data comes from the Claude API's beta Get Cost By Dimension endpoint (`GET /v1/organizations/analytics/cost`, `group_by[]=actor`, header `anthropic-beta: analytics-usage-cost-2026-08-24`).

For a `user_actor`, `email_address` is the user's current address, including for most people who are no longer members. It is null when the account has been deleted and for system-minted service accounts, and it can be withheld (null) for a former member.

The `name` field is the current full name. It reads `"Deleted User"` for a deleted account, or for a former member when the organization hides removed users' names. Otherwise it is null when the user has not set a name or when `email_address` is withheld. Samir's script should skip null addresses and label those rows by `user_id`.